**`PluginInstallationPreference` and `PluginInstallationTarget` (Claude API)**

`PluginInstallationPreference` and `PluginInstallationTarget` are two types in the organization Plugins resource of the Claude API. The preference is a string with four possible values: `"auto_install"`, `"available"`, `"not_available"` and `"required"`. The target is a union of two types, `PluginTargetOrganization` and `PluginTargetRBACGroup`.

```
PluginInstallationPreference = "auto_install" or "available" or "not_available" or "required"
PluginInstallationTarget = PluginTargetOrganization or PluginTargetRBACGroup
```